Piece by piece for the query, all at once for the results: that is how web search data reached the client in Anthropic's streamed Claude Messages API example with Claude Opus 5.6. A handler has to accumulate deltas for the call at index 1, yet read the results at index 2 straight from the `content` array in `content_block_start`, because `content_block_stop` followed with no deltas in between. The incremental block is `server_tool_use`, and the block delivered whole is `web_search_tool_result`.